**Review checklist: string handling in BigQuery and Redshift queries**

Use these checks on SQL bound for BigQuery or Amazon Redshift. They draw on the sql-queries skill from the Data Analyst plugin in anthropics/knowledge-work-plugins.

**Matching text**

- Case-insensitive search should fit the dialect. Redshift accepts `column ILIKE '%pattern%'`, as PostgreSQL and Snowflake do. BigQuery has no `ILIKE` and needs `LOWER(column) LIKE '%pattern%'`.
- Regular expressions should use the local form: `REGEXP_INSTR(column, 'pattern') > 0` in Redshift, and `REGEXP_CONTAINS` or `REGEXP_EXTRACT` with a raw string such as `r'pattern'` in BigQuery. The skill lists `column ~ '^regex_pattern$'` under PostgreSQL and `REGEXP_LIKE` under Snowflake.

**Combining and splitting values**

- Redshift aggregates strings like this:

```sql
LISTAGG(column, ', ') WITHIN GROUP (ORDER BY column)
```

- In BigQuery, the result of `SPLIT(str, delimiter)` is an ARRAY and should be treated as one. `ARRAY_TO_STRING(array, delimiter)` turns an array into a string.
- BigQuery array logic should rely on `ARRAY_AGG`, `ARRAY_LENGTH`, `UNNEST(array_column)` and `value IN UNNEST(array_column)`. Fields of a struct are addressed as `struct_column.field_name`.

**Redshift performance**

- Confirm that distribution keys (DISTKEY) are designed for collocated joins and that frequently filtered columns have sort keys (SORTKEY).
- Read the `EXPLAIN` plan for DS_BCAST and DS_DIST, the markers to watch when avoiding cross-node data movement.
- Make sure `ANALYZE` and `VACUUM` run regularly.
- Use late-binding views where schema flexibility is needed.